**Which file is the reference when fixed-name roles need restoring?**

*One of ours is `anthropic-efs-ingest`. I have the file we originally deployed, plus another setup file a colleague suggested. Enterprise Frontier Safeguards (EFS, beta) on Amazon S3.*

Use the file you deployed. When a customer-owned bucket's IAM roles have fixed names such as `anthropic-efs-ingest`, restore that same setup and don't move it to a different setup file.

How you restore depends on the original tool. With Terraform, rerun the apply command from the file's header in the same folder, with the same region and values. With CloudFormation, leave the stack untouched and contact your Anthropic account team at once. With your own tooling, re-create the roles under the same names, with the same trust policies and permissions.